**Turning an image into typed data with LlamaIndex and Claude**

An image-capable language model can describe a picture in prose, but application code often needs fields with known names and types. The Claude Cookbook's LlamaIndex multi-modal notebook, a Python example published on March 8, 2024, gets such fields with LlamaIndex's `MultiModalLLMCompletionProgram`. This class joins four parts into one program: a Pydantic output class, a set of image documents, a prompt template, and an `AnthropicMultiModal` LLM, which is LlamaIndex's abstraction for image understanding with Anthropic models.

The output class defines the shape of the answer. Pydantic models are Python classes with typed fields, and the notebook declares two of them:

```python
from pydantic import BaseModel

class TickerInfo(BaseModel):
    """List of ticker info."""
    direction: str
    ticker: str
    company: str
    shares_traded: int
    percent_of_total_etf: float

class TickerList(BaseModel):
    """List of stock tickers."""
    fund: str
    tickers: list[TickerInfo]
```

`TickerList` is the class handed to the `output_cls` argument of `MultiModalLLMCompletionProgram.from_defaults`, so the answer is parsed into a `fund` string plus a nested list of `TickerInfo` objects. The LLM arrives through a different argument, `multi_modal_llm`, which receives an instance created as `AnthropicMultiModal(max_tokens=300)`.

The notebook applied this program to a sample image named `ark_email_sample.png`, with a prompt asking for the stock information of just one fund. In the recorded run, the fund was ARKK and the single trade was a Buy of TSLA (TESLA INC). The numeric fields matched the declared types: `shares_traded` held the integer 93664, and `percent_of_total_etf` held the float 0.2453.